**Why won't my agent accept the update that turns workflows on?**

*It's an older agent with a custom tool whose name starts with `ant__`. I'm not even touching the tools in this update.*

Leaving the tools alone is the problem. In Claude Managed Agents (beta), an agent that has a custom tool named `ant__...` accepts only an update that sends `tools` with no `ant__` name in it. An update carrying just the `multiagent` block doesn't meet that condition.

Make both changes in one `agents.update()`: turn dynamic workflows on, and send `tools` with the offending tool renamed or removed. Check every entry before you send, because the `tools` value has to be free of `ant__` names altogether for the agent to accept the update.